# How to make a service account a workspace admin with curl

These steps use Update Service Account Workspace Member, an endpoint in the Claude API's beta organization API, to give a service account the `workspace_admin` role in one workspace.

**1. Get the right credential.** The call needs an OAuth access token with the `org:admin` scope. Obtain one by running `ant auth login --scope org:admin`, or through a workload identity federation rule. An Admin API key will not be accepted.

**2. Send the request.** Set `WORKSPACE_ID` and `SERVICE_ACCOUNT_ID`, and put the OAuth token in `ANTHROPIC_API_KEY`. Despite that variable's name, its value here has to be the `org:admin` token.

```bash
curl https://api.anthropic.com/v1/organizations/workspaces/$WORKSPACE_ID/service_accounts/$SERVICE_ACCOUNT_ID \
    -H 'Content-Type: application/json' \
    -H 'anthropic-version: 2026-10-21' \
    -H "Authorization: Bearer $ANTHROPIC_API_KEY" \
    -d '{
          "workspace_role": "workspace_admin"
        }'
```

The `workspace_role` in the body, of type `BetaNoBillingWorkspaceRole`, takes the place of whatever role the service account had in this workspace.

**3. Read the response.** Success is HTTP 200 with a `BetaServiceAccountWorkspaceMember` object. An example with placeholder values looks like this:

```json
{
  "created_by_actor_id": "created_by_actor_id",
  "implicit": true,
  "service_account_id": "service_account_id",
  "type": "service_account_workspace_member",
  "workspace_id": "workspace_id",
  "workspace_role": "workspace_admin"
}
```

Check that `workspace_role` shows the role you sent and that `workspace_id` and `service_account_id` match the membership you meant to change. The `implicit` field is a boolean.

The procedure works only for an explicit membership in a workspace that is not archived, and the service account must not be archived either.